# Diagnostic checklist: when Claude Code's environment doesn't match what you configured

Claude Code 2.1.359 (January 5, 2027) added messages for situations in which a setting or action looks complete but has a different result. Work through these checks in order.

- [ ] **Is the allowed folder reached through a symlink?** The sandbox limits where commands can write. Sandboxed commands may be unable to write to a folder you allowed when that folder is reached through a symbolic link, and the release added a warning for exactly that case.

- [ ] **What did the sandbox block?** On Linux, open the transcript view. It gained the list of requests that the sandbox blocked, so you can compare a failed command with what was refused. This list was added for Linux.

- [ ] **Is the temp folder a full path?** Check two values: the `CLAUDE_CODE_TMPDIR` environment variable and the system temp folder. Either one triggers a new warning when it isn't a full path. A literal `~/tmp`, with the tilde never expanded, is a typical cause.

- [ ] **Did a background MCP task really stop?** An MCP server can run a task in the background on Claude's behalf. If you edit or rewind the message that started the task and the server doesn't confirm the stop, the task may still be running. The release added a warning for this, and it appears outside the terminal.

If none of these messages appears, run `claude --version` to confirm that the installed version includes them.